**README excerpt: running this repository's Claude API examples locally**

The examples authenticate through CLI sign-in, which uses `ant`, the Claude Platform command-line tool. Our contributors mostly have Go installed, so these notes build it from source.

**Build.** Your Go version must be 1.26.11 or later.

```bash
go install github.com/anthropics/anthropic-cli/v2/cmd/ant@latest
```

The executable lands in `$(go env GOPATH)/bin`. When that directory is absent from your `PATH`, append it:

```bash
export PATH="$PATH:$(go env GOPATH)/bin"
```

**Sign in.** Run `ant auth login` and finish in the browser that it opens. On a first sign-in you pick a workspace, preceded by an organization if you are a member of more than one. An access token for the chosen workspace is then stored locally.

**SDK examples.** These need no token handling, because the SDKs locate the stored token by themselves, as does the `ant` CLI. Construct the client with no arguments. The Java example differs in form and uses `fromEnv()`. If `ANTHROPIC_API_KEY` is set in your shell, the SDK and the CLI use that key and don't look for your sign-in.

**cURL examples.** cURL does not discover the token, so every request carries this option:

```bash
-H "Authorization: Bearer $(ant auth print-credentials --access-token)"
```

Keep the command substitution in place. Whenever `ant auth print-credentials` runs, it checks the token and renews it first if it has expired or is close to expiring. Should it print a warning that renewal failed, repeat `ant auth login`.